The `customize` object passed to `client.init()` controls the look of the Zoom Meeting SDK's Component View. In the Zoom plugin's Embed Meetings guide, its `video` key accepts `isResizable`, `viewSizes` with a width and height for `default` and `ribbon`, and `popper.disableDraggable`. A separate key, `activeStateEnabledMode: { enabled: true }`, is the one the guide labels as active speaker view.

```javascript
customize: {
  video: {
    isResizable: true,
    viewSizes: {
      default: { width: 1000, height: 600 },
      ribbon: { width: 300, height: 700 }
    },
    popper: {
      disableDraggable: false
    }
  },
  activeStateEnabledMode: {
    enabled: true
  }
}
```